**Q: Our sales team wants to ask database questions in plain English. I'm new to the Claude API. Where should I start to get SQL out of Claude?**

A: The Claude Cookbook has two recipes that turn natural language into SQL. "How to make SQL queries with Claude", by Alex Albert from March 2024, gives Claude the database schema as context and generates SQL queries from natural language questions. Its method, supplying the schema, is a sensible first step for a newcomer.

"Text to SQL with Claude", by Mahesh Murag from September 2024, uses more techniques: RAG (retrieval-augmented generation, which retrieves relevant material for the prompt), chain-of-thought (step-by-step reasoning) and self-improvement. Both recipes are listed in the RAG & Retrieval category.